Readers take a blank downtime section to mean the machines never stopped, which is a different claim from the data being missing. To keep those apart, the claude-for-manufacturing plugin's downtime record contract forbids an empty section when there are no downtime records at all. What the report does instead is degrade and state that downtime data was not available. The skill bound by this rule is `daily-production-report`.